**Can I put an allowlist and a blocklist on the same web fetch tool? I want `example.com` allowed except for one internal subdomain.**

No. Claude's web fetch tool accepts `allowed_domains` (fetch only from these) or `blocked_domains` (never fetch from these), and the two cannot be combined. Choose the list that describes your rule best. In a Messages API request, a blocklist looks like this:

```json
{
  "type": "web_fetch_20250910",
  "name": "web_fetch",
  "blocked_domains": ["private.example.com"]
}
```

Alternatively, drop the blocklist and name only the permitted sites in `allowed_domains`. If you build on Claude Managed Agents, the same two fields exist, and you set them on the `web_fetch` entry of the agent toolset.